**My plan: create a Claude Enterprise group over the Admin API, then send a follow-up update that attaches our custom roles. Will that work?**

Only the first half. `POST /v1/organizations/rbac_groups` accepts a `name` of 1 to 255 characters and returns a group with `source_type: "direct"`, which marks a group your enterprise created itself. The new group starts with no roles (`role_ids` is `[]`) and no members.

The follow-up fails as a plan because the update endpoint, `POST /v1/organizations/rbac_groups/{rbac_group_id}`, can change `name` and nothing else. It offers no way to attach roles to the group. Members are a separate matter: you add them through the group's `/members` endpoint. Creating and updating both require an Enterprise Admin API key with `write:rbac_groups`.